**Where a customer checks an app's cost or disconnects it**

A customer who pays for an app's Claude API usage through Linked billing (beta) may want to review this month's cost, cap the app's monthly spending, or cut the connection. These tasks happen in the customer's own Claude Console, not in the app's product, and they call for the Admin or Billing role. To disconnect, the member selects the app, chooses **Unlink**, and confirms in a dialog box. The Console page that holds all of these controls is named Linked platforms.